A developer at an online tutoring service already has a job that re-reads the last 4 hours of security sign-off records every few minutes. He asks what happens to a record that only becomes available days after the event, long after it has left that span.

The integration for Security posture activities has a second schedule for this case. Once a day, it runs the same read loop against the Compliance API Activity Feed, with `created_at.gte` set 15 days back in place of 4 hours. The filter `activity_types[]=org_security_control_attestation_updated`, the paging and the deduplication on `id` stay as they are.

This daily re-read picks up an activity that becomes queryable as much as 14 days after its `created_at`. He can reuse his existing loop with the look-back window as a parameter, then send any newly stored activities to his security information and event management (SIEM) system.